**SOQL clause order**

SOQL, the query language that the Salesforce REST API runs through `GET /query`, arranges its clauses in a set order. The Salesforce reference in Anthropic's claude-tag-plugins repository gives the grammar as follows, with square brackets marking optional parts:

```
SELECT fieldList [, (childSubquery)]
FROM objectType
[USING SCOPE filterScope]
[WHERE conditions]
[WITH SECURITY_ENFORCED]
[GROUP BY fieldGroupBy [HAVING condition]]
[ORDER BY fieldOrderBy [ASC|DESC] [NULLS {FIRST|LAST}]]
[LIMIT n]
[OFFSET n]                  -- max 2000, avoid for deep paging
[FOR {VIEW | REFERENCE | UPDATE}]
```

`OFFSET` cannot exceed 2000 and should be avoided for deep paging.